**A colleague insists Anthropic never says anything about how long a model will stick around, so we shouldn't plan past next quarter. True?**

Your colleague is mistaken. Anthropic makes retirement commitments for Claude models, and the Claude Platform documentation records them on the "Model deprecations" page (https://platform.claude.com/docs/en/about-claude/model-deprecations), next to each model's lifecycle status.

Claude Mythos 5.1 shows what such a commitment looks like. The model was released on September 1, 2026, and its retirement is listed as "Not sooner than September 1, 2027." Read that wording carefully: it names the earliest date on which retirement could happen, not a scheduled shutdown day. For your planning, look up the commitment for each Claude model that you use on that page.